A journal has just accepted a postdoctoral researcher's paper on an NIH-funded trial. His mentor says the manuscript must also be deposited somewhere, and he wants to know where, when and why.

The example text in section 10.1.11 of the clinical trial protocol template in Anthropic's clinical-trial-protocol skill (anthropics/healthcare repository) describes the relevant rule, the National Institutes of Health (NIH) Public Access Policy. As the template puts it, the policy ensures that the public has access to the published results of NIH-funded research. It requires scientists to submit final peer-reviewed journal manuscripts that arise from NIH funds to the digital archive PubMed Central upon acceptance for publication. By that description, the version to deposit is the final peer-reviewed manuscript, the destination is PubMed Central, and the trigger is acceptance, which for his paper has already happened.